# Decision guide: the next request after an advisor tool response

The advisor tool (beta) adds a server-side consultation to a Messages API request: the executor model emits a `server_tool_use` block, and an advisor model answers in an `advisor_tool_result` block. What you send next depends on how the response ended.

**The stop reason is `"pause_turn"`, and the advisor's `server_tool_use` block has no result.** The consultation has not run yet. Append the assistant message as is, including that block, and resend with the same advisor tool and the `advisor-tool-2026-03-01` header. Adding a user message or `tool_result` is unnecessary. The API completes the call and lets the executor continue. A second pause is handled identically.

**The stop reason is `"pause_turn"`, and the request enabled Resumable Messages (beta).** Continue with the response's resumption token. Enabling the feature on a continuation that lacks the token can produce a 400 error.

**The stop reason is `"tool_use"`, and an advisor call is outstanding.** The executor also invoked a client tool, one that your application runs. Reply with your `tool_result` blocks as you normally would. The advisor call is carried out at the start of that request.

**The result's `content.type` is `advisor_tool_result_error`.** The advisor failed and `error_code` says why. The request still succeeded, and the executor went on without the advice.

**The request returned HTTP 429.** The executor model was rate-limited and the whole request failed. Throttling of the advisor looks different, appearing as `too_many_requests` inside the tool result. Advisor calls share a rate limit bucket with direct calls to the same model, so both kinds of traffic count against it.